A woman who runs a small bakery has written down her daily takings for three months. The column of figures is long, and she cannot tell by reading it whether business is rising or falling. She wants a picture of the numbers instead of a list.

Graph Maker is a plugin built for this job. It is made by Pagespool and listed in the Claude marketplace on claude.com, and Pagespool's description of it begins, "Turn your numbers into a graph." The numbers come from the user, and the plugin draws them as lines or bars.

To get it, she opens the listing at https://claude.com/marketplace/plugins/graph-maker and selects the "Add to Claude" link, which opens in a new tab. The same page shows "Made by Pagespool," so she can see which developer is behind the plugin before adding it.